Finance at a public library consortium asks for a plain formula: what does one reader's question cost when Claude can query the catalogue and also look things up online? The developer's first draft multiplies the length of the reader's message by a price and stops there.

A Claude API request that uses tools is billed on three components. First comes the total number of input tokens sent to the model, and that total includes the `tools` parameter, where the catalogue function's name, description and schema are defined. Second comes the number of output tokens Claude generates. Third, when a server-side tool (one that Anthropic runs) is involved, usage-based pricing applies; web search, for instance, is charged per search performed.

The catalogue lookup runs in the library's own code, so it contributes only tokens. The online lookup contributes the third line of the formula.